**What to give support after a failed Admin API call**

When a call to the Claude Enterprise Admin API fails and support needs to be contacted, the value to quote is an identifier of the form `req_...`. Every error response includes it, next to a top-level `"type": "error"` and a nested `error` object holding a type and a message. Its field name is `request_id`, as the full layout shows: `{"type": "error", "error": {"type": "<error_type>", "message": "..."}, "request_id": "req_..."}`. This applies to the public beta, which is open to Enterprise plans with usage credits enabled.